## Worked example: one container per session, with memory stores

A team runs Claude Managed Agents in a self-hosted environment. Its sessions attach memory stores, and each session should get a fresh Docker container.

**On the host**, `ant beta:worker poll --on-work` stays in charge of claiming work (the SDK poller would serve equally well). It invokes a spawn script once for every claimed work item and delivers the item as JSON on stdin.

**In the image**, the team uses the SDK worker in place of `ant beta:worker run`, since the `ant` CLI worker doesn't mount memory stores. The entrypoint, written with the Python, TypeScript or Go SDK, constructs `EnvironmentWorker`, calls `handle_item()` (`handleItem()`, `HandleItem()`), and turns signals into cancellation so that a stopped container still uploads its changes.

**Between the two** sits the spawn script. `--on-work` leaves `ANTHROPIC_WORK_SECRET` unset, so the script extracts it from stdin:

```bash
#!/bin/bash
# spawn.sh
ANTHROPIC_WORK_SECRET="$(jq -r '.secret // empty')"
export ANTHROPIC_WORK_SECRET
exec docker run --rm \
  -e ANTHROPIC_SESSION_ID -e ANTHROPIC_WORK_ID -e ANTHROPIC_ENVIRONMENT_ID \
  -e ANTHROPIC_BASE_URL -e ANTHROPIC_WORK_SECRET \
  my-sdk-worker-image
```

With those variables forwarded, `handle_item()` takes no arguments: it finds the three IDs and the secret in the environment. A team that prefers explicit wiring can supply the secret as `work_secret=` in Python, `workSecret` in TypeScript or `WorkSecret` in Go.

The secret is what the worker uses to download each store into `/mnt/memory/`, at a path derived from the store's name and described to the agent in the system prompt. Running on the secret alone needs Python SDK 1.5.0, TypeScript SDK 0.125.0 or Go SDK 1.72.0 or later.